Seeing the classic renderer at startup despite a `tui` setting saved as fullscreen can come down to how you reach Claude Code. Two environments take precedence over that setting: an SSH connection to Claude Code running on Windows, and iTerm2's `tmux -CC` integration mode. To get fullscreen rendering, the research preview mode, in either one, use the environment variable that ranks higher than this rule:

```bash
CLAUDE_CODE_NO_FLICKER=1 claude
```